**"Operation does not exist" from STS. Did we forget to switch something on in our AWS account?**

*We're wiring an ECS task to the Claude API through Workload Identity Federation, and I assumed this was the outbound federation setting.*

The account setting produces a different error. When outbound web identity federation is disabled, `GetWebIdentityToken` fails with `OutboundWebIdentityFederationDisabledException`. A report that the operation doesn't exist calls for two checks on the client.

Start with the endpoint. AWS serves `GetWebIdentityToken` only on regional STS endpoints, so pin the client to a region. In Python with boto3:

```python
import boto3

sts = boto3.client("sts", region_name="us-east-1")
```

Then look at the AWS SDK version that the task runs with, because that version has to include the `GetWebIdentityToken` API.